CreateAgent (`client.beta.agents.create` in the Python and TypeScript SDKs) is where work with Claude Managed Agents, a beta, starts. Its body takes `model`, `system`, `tools`, `mcp_servers` and `skills` as top-level fields. CreateSession (`client.beta.sessions.create`) comes afterwards and refers to the agent. That second request has two required fields, `agent` and `environment_id`:

```json
{
  "agent": "agent_abc123",
  "environment_id": "env_abc123"
}
```

The SDK adds the header `anthropic-beta: managed-agents-2026-04-01` to both calls automatically.